An admin reviewing the Enterprise usage dashboard will find that Claude Code's project instructions register mostly as cache-read tokens, with little in standard input tokens. Prompt caching explains it: on Claude for Enterprise, the full token charge falls once in each session and again whenever the session sits idle until the cache expires, rather than with each message. Teams therefore need not trim lines from `CLAUDE.md` just to lower per-message cost, though brevity still saves context-window room and improves signal-to-noise.